The linter has flagged one function in a pull request to the Anthropic SDK for Rust, and its author is sure the warning is wrong for this case. He is tempted to switch the check off for the whole module.

The style notes in the CLAUDE.md of anthropics/anthropic-sdk-rust point him to a narrower fix. In the library code, `unsafe` is forbidden and `clippy::pedantic`, the stricter group of Clippy lints, is on. The crate-wide exceptions are kept in `src/lib.rs`, and each one carries its reason. Any other `allow` goes on the one item it is for. He checks `src/lib.rs` to see whether the lint is already an exception. If it isn't, he puts the `allow` on that single function and leaves the rest of the module checked.